# Restoring the old `tools` flips which thinking is valid

A recent deployment edited the `tools` sent to `claude-opus-5-6`, and running conversations began failing with "The block is bound to a different conversation." Reinstating the previous `tools` makes the pre-edit thinking blocks pass preserved thinking's prefix check once more. Any thinking Claude wrote while the edit was in place fails from then on. Delete those newer blocks, or continue to send `prefix_mismatch_behavior: "drop_block"` with the beta header `thinking-binding-controls-2026-08-01` so the Claude API discards them. This approach, undoing the change, suits changes that happened recently.